The message "No shared content found" in Claude tells a user that they have no shared chat snapshots. When snapshots do exist, the same window gives three details per chat: its title, the date it was shared, and its link. This window is the **Shared chats** modal, which people on Free, Pro, Max, or Ultra plans reach through Settings > Privacy and the "Manage" button under **Privacy settings**.